**`filter: "interactive"` on `read_page`**

`filter: "interactive"` is one way to narrow a `read_page` call on a large page in Claude's browser use tool (`browser_toolset_20260801`); passing the `ref` of a container element is another. Either returns a focused subtree of the accessibility tree. The two inputs look like this:

```json
{ "filter": "interactive" }
```

```json
{ "ref": "ref_2" }
```

A tree read of a typical page often costs fewer input tokens than a screenshot and yields references Claude can act on immediately. Screenshots stay the right observation when visual layout, images or rendering state matter.